**We over-provisioned: a $50 budget on an agent session that has burned $8 so far. What's the smallest cap I can shrink it to?**

Anything strictly above the amount already spent. Claude Managed Agents (beta) lets a session update move `max_list_cost` down as well as up, provided the new value is greater than the session's consumed list cost, meaning its spend priced at public list rates.

Amounts are strings of cents. With exactly $8 consumed, `"1000"` ($10) is accepted, while `"800"` (equal) and `"600"` (below) both fail with a 400 error:

`budget.max_list_cost must be greater than the session's consumed list cost`

Read the current spend from `usage.list_cost` before choosing. That figure is rounded to whole cents, so go at least a cent above it.